# Creating a Claude Managed Agents session in Rust

In Claude Managed Agents, a beta part of Claude Platform, agents are persistent objects that are created once and referenced by ID. Starting a session in the Rust SDK therefore means pointing at an agent and an environment that already exist. The steps below assume a `client` plus two stored strings, `agent_id` and `environment_id`.

**Step 1: import from two modules.** `SessionCreateParams`, `BetaManagedAgentsBudget` and `BetaManagedAgentsSessionAsyncToolsParams` live in `anthropic::types::beta::sessions`. The money types `BetaCurrency` and `BetaMonetaryAmount`, which a budget needs, sit one level up in `anthropic::types::beta`.

**Step 2: build the parameters.** The builder takes the two IDs. Settings such as `.async_tools(...)` and `.budget(...)` are chained after `.build()`.

**Step 3: send the request.** The methods under `client.beta()` add their beta header themselves.

```rust
use anthropic::types::beta::sessions::{
    BetaManagedAgentsSessionAsyncToolsParams, SessionCreateParams,
};

let params = SessionCreateParams::builder()
    .agent(&agent_id)
    .environment_id(&environment_id)
    .build()
    .async_tools(BetaManagedAgentsSessionAsyncToolsParams::enabled());
let session = client.beta().sessions().create(params).await?;
println!("Trace: https://platform.claude.com/workspaces/default/agents/sessions/{}", session.id);
```

Here `BetaManagedAgentsSessionAsyncToolsParams::enabled()` turns async tools on for this session.

**Step 4: open the trace.** The returned session has an `id` field, and that value completes the trace address printed on the last line. The `default` segment is correct only for an API key in the Default workspace. With a key from any other workspace, put that workspace's ID in its place.